`/v1/messages` is the applicable endpoint for the data handling status of interleaved thinking, the Claude Platform feature where Claude reasons after a tool returns and before it acts again. Two items are rated for that endpoint. HIPAA has the status Eligible. Zero data retention also has the status Eligible, although with the added condition that restrictions apply to Covered Models.